**Tracking both a status and a category for a session**

Some session browsers need to record two things about a conversation at once. An app can store that state in its own database with `session_id` as the key, or it can combine the values into one string, for example `"review:urgent"`, and split them when reading. These workarounds exist because the `tag` on a Claude Agent SDK session (Python, v0.1.51+, written by `tag_session()`) holds just one string, never a list.

```python
from claude_agent_sdk import list_sessions

for s in list_sessions(directory="/path/to/project"):
    if s.tag and ":" in s.tag:
        first, second = s.tag.split(":", 1)
```